Before planning to switch an agent's persona or constraints mid-session in Claude Managed Agents, a developer should check the agent's primary model. Claude Haiku 5.5 qualifies, as do Claude Sonnet 5.5 and later and Claude Opus 4.8 and later. Versions 5, 5.1 and 5.2 of both Claude Mythos and Claude Fable qualify too. Claude Sonnet 5 is excluded. These models are the ones that accept `system.message`, the event for adding system context, and an unsupported primary model leads to rejection.